A warehouse inventory tool has a typed helper that accepts the HTTP response from a Claude call and records its headers. The helper's signature names `LegacyAPIResponse`, imported from `anthropic._legacy_response`. Now that the project is moving from 0.x to 1.x of the `anthropic` Python SDK, that annotation no longer describes what the helper receives.

The value comes from `.with_raw_response`, the accessor that returns the response object instead of only the message. In 1.x, imports and annotations of `anthropic._legacy_response.LegacyAPIResponse` are replaced with one of two classes available from the top-level package: `anthropic.APIResponse` for results of a sync client, and `anthropic.AsyncAPIResponse` for results of an async client. The inventory tool is synchronous, so the helper becomes:

```python
from anthropic import APIResponse

def record(raw: APIResponse) -> None:
    print(raw.headers["request-id"])
```